**`Field(description=...)` for prompt parameters (Python MCP server)**

`Field(description=...)` describes a parameter of a prompt in a Python MCP server, where a prompt is a pre-built instruction returned to clients as messages. Each parameter is an argument of the prompt function, and its value can be placed into the prompt text through an f-string, as `doc_id` is here:

```python
def format_document(
    doc_id: str = Field(description="Id of the document to format")
) -> list[base.Message]:
    prompt = f"The id of the document you need to reformat is: {doc_id}"
    return [base.UserMessage(prompt)]
```

The `base` types come from `from mcp.server.fastmcp.prompts import base`.